**Questions and Answers on the Sanity Connector for Claude**

*What is the Sanity connector?*
It is an integration listed in the Claude marketplace. A user who adds it can create their structured content in Sanity, query that content and manage it, all directly from Claude.

*Which formats appear in its document-writing tools?*
Two formats appear, JSON and Markdown, and each has one tool for creation and one for editing. The JSON pair is `create_documents_from_json` and `patch_document_from_json`. The Markdown pair is `create_documents_from_markdown` and `patch_document_from_markdown`.

*Is there a naming detail to watch in those four tools?*
The creation tools use the plural word "documents," while the patch tools use the singular "document." The edit tool for Markdown is therefore written `patch_document_from_markdown`, and its creation counterpart is written `create_documents_from_markdown`.

*Does the connector include anything for rules or guidance?*
Four of its tools fall under that heading. Rules are the subject of `list_sanity_rules` and `get_sanity_rules`, which differ only in their opening verb. The other two are `migration_guide` and `read_docs`.

*How do these tools relate to the connector's stated purpose?*
The summary in the Claude marketplace is "Create, query, and manage structured content in Sanity." Judged by their names, the JSON and Markdown tools belong to creating and managing content, while the four rules and guidance tools refer to reference material rather than to a user's own documents.